**What's the actual downside if Claude Fable 5.1 just lets a failed prefix check slide? No error sounds like a win.**

There are two downsides. The prefix check fails when, for example, `system`, `tools`, or an earlier message changed after Claude produced a thinking block. In the no-error case on Claude Fable 5.1, Claude Opus 5.5, Claude Sonnet 5.5, or Claude Haiku 5.5, the failing blocks reach the model like any other input, so you're billed for them. Claude also works from reasoning about content that has since changed, such as thinking based on instructions you later replaced. These models can also return a 400 error for such a request when `prefix_mismatch_behavior` is unset.